`forceLoginOrgUUID` is a Claude Code setting that an organization fills in with its organization ID in the example file `settings-hipaa.json`. It checks claude.ai sign-ins only, so Claude Console sign-ins fall outside it. Because of that gap, the HIPAA settings example README in the anthropics/claude-code repository advises organizations not to give developers Claude Console access.